**Briefing: the Duende Agent Skills plugin for Claude Code**

Duende Agent Skills is a plugin listed in the Claude plugin marketplace on claude.com. Its identifier, which appears in the listing's address, is `duende-skills`, and the page is found at https://claude.com/marketplace/plugins/duende-skills.

The plugin supplies two kinds of component, skills and agents, and both are aimed at Duende development. The product they are built for is Claude Code.

According to the listing's description, the skills and agents cover six subjects:

1. OAuth/OIDC protocols, where OIDC stands for OpenID Connect
2. IdentityServer
3. Token management
4. Authentication and authorization in ASP.NET Core
5. BFF patterns, where BFF stands for backend for frontend
6. Secure identity architecture

All six belong to the field of identity and access: establishing who a user is (authentication) and deciding what that user may do (authorization). Two of the entries name specific technologies, IdentityServer and ASP.NET Core. One names a pair of protocols, OAuth and OIDC. The other three name areas of practice or design, which are token management, BFF patterns and secure identity architecture.

The marketplace page for Duende Agent Skills also carries an install option and a link for viewing the plugin's code.